**Decision guide: does "Beyond the basics with Claude Code" cover your question?**

A Claude Code user who is choosing among Code with Claude recordings can check this London ("ldn") session against the question at hand. "Beyond the basics with Claude Code" covers four mechanics, and each one matches a different question.

| If your question is about | The session's matching topic |
|---|---|
| Connecting tools | Wiring tools in with MCP |
| Capturing what your team knows | Packaging team knowledge as skills |
| Running in auto mode | Using auto mode safely |
| The quality of your CLAUDE.md | CLAUDE.md done well |

Level matters as well as topic. According to the description on claude.com, these four mechanics are what set "real leverage" apart from basic Claude Code use, and the title places the session beyond the basics.

Take a developer who already uses Claude Code in a basic way and now wants to bring in tools and capture the team's know-how. Two of the topics apply directly: MCP for the tools, and skills for the team knowledge. A colleague whose concern is safety in auto mode, or doing CLAUDE.md well, would find those subjects in the same session.

The session can be watched as a recording, which its claude.com page offers under "Watch recording."